**How to find the right place for a personal data request involving Claude**

Anthropic does not set out to train Claude on personal data, but the Internet holds a great deal of information about people, so some may be included in training data incidentally. A person with a question about their own data can work through these steps.

**Step 1: Identify the controller.** Anthropic sometimes acts as a data processor, meaning that it processes personal data on behalf of a commercial customer that uses Anthropic's Commercial Services. In that arrangement the commercial customer is the controller, and Anthropic's Privacy Policy does not apply. The customer's own policies describe how it handles the personal data, so those are the documents to review.

**Step 2: Otherwise, read Anthropic's Privacy Policy.** It sets out a person's rights over their personal data, including in relation to Anthropic's training activities. Among those rights are requesting a copy of the data, objecting to its processing, and asking for its deletion.

**Step 3: Expect limits.** Anthropic makes every effort to respond to such requests. The rights themselves are limited, though, and the process Anthropic may need to follow to act on a request about its training dataset is complex.

**Step 4: For commercial offerings, check two further resources.** Anyone who wants more detail about using products such as the Anthropic API or Claude for Work, or who needs to know how to contact Anthropic about privacy, can consult the Trust Center and the Commercial Terms.